A tabletop-campaign note keeper has a function that copies fields one by one from a wide Claude API response struct into narrower Go types. It is tedious to maintain, and a forgotten field goes unnoticed.

That wide struct is a response union, which flattens the fields of all its variants, and the Anthropic Go SDK can convert it directly. One way is a variant-specific method following the `.AsFooVariant()` naming pattern. The other is `.AsAny()`, where the union has it, which fits a type switch. With an illustrative union `animal`:

```go
switch variant := animal.AsAny().(type) {
case Dog:
case Cat:
default:
	panic("unexpected type")
}
```

The same method picks text out of a message returned by `client.Messages.New()`:

```go
for _, block := range message.Content {
	if textBlock, ok := block.AsAny().(anthropic.TextBlock); ok {
		fmt.Println(textBlock.Text)
	}
}
```